A logistics developer named Tomás is sketching how his route-planning server and its client should talk when a long job stalls on a missing delivery detail. He wants the exact order of messages.

The persistent tool workflow in Model Context Protocol (MCP) proposal SEP-2322 (created 2026-02-03) uses MCP Tasks and lays out six steps:

1. The server sets the task status to `input_required` and can pause processing.
2. The client calls `tasks/get` and sees that more information is needed.
3. The client calls `tasks/result`.
4. The server returns an `InputRequests` object, which describes what it needs.
5. The client calls `tasks/input_response` with an `InputResponses` object and the `Task` metadata field.
6. The server resumes processing and sets the status back to `working`.

SEP-2322 is a Final proposal kept as a historical record, so Tomás checks the current MCP specification for later changes before building.